**Beyond the head-of-research agent handing out tickers, what other pieces does the SEC-filings workshop bring in?**

*The Research Desk* (`research-desk/` in anthropics/cwc-workshops) builds its SEC-filings research desk on Claude Managed Agents with five further components: sub-agent specialists, an edgartools Skill, scorecards that are outcome-graded, a shared memory store, and a weekly memo deployment. These sit alongside the core design of this Code with Claude workshop, in which a head of research dispatches one analyst session per ticker through a custom tool fulfilled by the participant's server, all behind a self-hosted Next.js console.